"Write out your reasoning before giving the category" is the kind of line to delete when a classification prompt moves from Claude Haiku 4.5 to Claude Haiku 5.5. Instructions that ask the model to write its reasoning should come out of migrated prompts. The change behind this cleanup is the addition of safety classifiers, which are new in Claude Haiku 5.5 and can decline a request with `stop_reason: "refusal"`.